Jonas, a marketer at a software company, put every requirement for a signup page into one long request, then replied "This doesn't look right." He isn't happy with the result.

A few habits get better work from Claude Design:

- Import a complete design system, including styles, fonts, and components. The Free plan doesn't include design systems in Claude.
- Begin with the core layout and content, then add interactions, edge cases, and polish.
- Say early whether the design must work on mobile, tablet, and desktop, or just one of them.
- Give specific feedback. "Tighten the spacing between form fields to 8px" can be acted on, while a vague complaint is hard to use.
- Name components that exist in the brand's system, as in "Use the Primary Button component" or "Apply the Card layout pattern."

Jonas restarts with the bare form, desktop only.